A developer at a podcast transcription company has Claude traces flowing into her monitoring tool and wants to write alerts on them. She has been guessing at names to filter on by scrolling through raw output, and her queries keep coming back empty.

Claude Platform's OpenTelemetry traces have a documented structure. Each trace is made of spans, the units of work in OpenTelemetry. Spans are named, they have parent-child relationships, and they carry attributes.

That structure gives her three things to build queries on: the name of the span she cares about, its parent and children, and its attributes. The span reference at `https://platform.claude.com/docs/en/api/opentelemetry/spans.md` lists the span names, their parents and children, and the attributes, so she can copy exact names into her alerts.